The `workflow_run.*` events are how a client of Claude Managed Agents (beta) tracks a dynamic workflow run, a unit of many-piece work that an agent starts inside a multiagent session. There are seven of them: `workflow_run.created`, `workflow_run.status_running`, `workflow_run.status_idle`, `workflow_run.status_ended`, `workflow_run.error`, `workflow_run.phase_started` and `workflow_run.phase_ended`. All seven have a `workflow_run_id` field that ties the event to its run. The field can be `null` in one case, on a `workflow_run.error` sent when no run was created. The events have no webhooks.